# Questions from a team adopting artifact templates in Claude Code

**What are we adopting?**
Artifact templates belong to a claude.ai account and include Claude Docs and Claude Design, with others such as Sheets on some accounts. Claude Code can fill one in from a session where artifacts are available (Pro, Max, Ultra, Team, and Enterprise plans).

**Does an administrator need to do anything?**
On Team and Enterprise plans, yes, if the template is off. An Owner enables it on claude.ai under **Organization settings > Artifacts**. Enterprise plans that use custom roles add a second check, since each person's role must include the template.

**I turned off the Claude Docs connector. Can I still make a spreadsheet from Sheets?**
Not until you turn it back on. Claude relies on that connector to write the content of Sheets as well as Docs.

**Do I have to know a template's name?**
No. A description such as "write this plan up as a doc for the team" lets Claude choose the matching template. Claude populates it from the request and from what the session already holds, then hands you the link.

**What if I want a file?**
State the format, for example `.csv`.

**Where do I make edits?**
Follow the link, which opens that template's editor on claude.ai. Asking Claude for further changes from the Claude Code session remains possible too.

**How does that work for a design canvas?**
The `/design` command, which needs Claude Code v2.1.265 or later, publishes a canvas of artboards as a Claude Design artifact. Open it in a desktop browser, pick an element on an artboard, and alter it; changes save automatically. PNG and PDF export is available for each artboard.